**Two things that can block an extension on an older MCP version**

An extension can fail to take effect on Model Context Protocol (MCP) `2025-11-25` or an earlier version for two separate reasons. The extension may not support the negotiated protocol version, or the SDK may be unable to transmit and read the declaration, which the published schemas for these versions do not include. Developers should confirm both points in advance. The field whose SDK support needs confirming is `capabilities.extensions`, exchanged through `initialize`.